Being signed out of claude.ai inside Claude Desktop's built-in browser after an update has a documented cause for anyone whose claude.ai cookies had been imported from a different browser. The sign-out happened at the next launch, and it came from v4.16336.0, released on 2026-11-03. In that version claude.ai was dropped from the list of sites supported by the built-in browser's cookie import.